**New to the agency here. I signed in to Claude Code in my terminal through Claude for Government and wanted to try Remote Control and a cloud scheduled task. Can I use those?**

They aren't available in that setup. With Claude for Government, the Claude Code command-line tool has no access to the Claude Code features that require a claude.ai account. Cloud sessions, Remote Control, and cloud scheduled tasks are examples of such features, and the limit covers any others with the same requirement.

On a correctly configured device, the only sign-in option is the **Cloud gateway** screen showing your agency's gateway address, so claude.ai sign-in isn't offered. Fast mode is unavailable too. Claude Code is in early access in Claude for Government.